**Q:** Writing the third branch of my permission `match` for Claude Managed Agents custom tools in Python. Allow and ask are done. For deny, won't the agent sit waiting unless I send something back?

**A:** The server answers a denied call itself, so your client has no part to play. When an `agent.custom_tool_use` event arrives with an `evaluated_permission` of deny, don't run the tool and don't send a `user.custom_tool_result` for it. You can leave the branch out altogether and keep reading the stream:

```python
if event.type == "agent.custom_tool_use":
    match event.evaluated_permission:
        case "allow":
            ...  # run the tool, send user.custom_tool_result
        case "ask":
            ...  # send user.tool_confirmation, run only if approved
    # On deny, do nothing: the server answers the call itself.
```

If you use the SDK's session tool runner instead, install the latest SDK, because an older runner can run a denied call.